**Getting a code intelligence plugin's language server to start**

Claude Code launches a language server by command name, so a missing or unreachable binary keeps a code intelligence plugin's server from starting. The repair has three steps: install the binary, verify that it's on the `PATH` of the terminal where you launch `claude`, and begin a new session. For the verification step, a command like `which typescript-language-server` does the job.